**Q: New to this. I got Claude to list everything it remembers about me, and now I'd like to keep a copy, maybe try it in a different AI tool. What do I do with it?**

Copy the exported memory and paste it into a local file on your computer. You can hold on to that file as a backup or bring it to another AI service. This works on Claude's legacy memory experience, which you have if Memory appears in Settings > Capabilities or the updated Settings layout shows "Generate memory from chat history." To get the text again later, ask Claude in a chat: "Write out your memories of me verbatim, exactly as they appear in your memory."